**Worked example: an archive of short and long agreements on Claude Haiku 5.5**

An archive mixes brief subleases with very long ones, and the team wants to know what Claude Haiku 5.5 would charge to summarize it. One rate will not cover both groups. Prompts over 100,000 tokens are billed at long-prompt prices, $0.50 USD per million input tokens and $2.50 USD per million output tokens. Prompts of 100,000 tokens or fewer cost $0.10 USD and $0.50 USD respectively.

*Step 1: sort.* Use token counting with the `claude-haiku-5-5` model on each document to see which set of prices applies to it.

*Step 2: price a long agreement.* Anthropic's estimate for a 300,000-character agreement assumes 108,000 input tokens and 3,100 output tokens, thinking included. At long-prompt prices:

- Input: 108,000 × $0.50 / 1,000,000 = $0.054
- Output: 3,100 × $2.50 / 1,000,000 = $0.00775

Across 1,000 such agreements that is $54 plus $7.75, about $61.75 USD.

*Step 3: price a short agreement.* Take a hypothetical 40,000-token prompt with a 2,000-token response:

- Input: 40,000 × $0.10 / 1,000,000 = $0.004
- Output: 2,000 × $0.50 / 1,000,000 = $0.001

*Step 4: substitute real measurements.* The output counts above are assumptions, and real output length varies by document and from run to run, so actual cost might differ. Summarize a few documents from the archive, multiply each response's token counts by the rates listed on the Pricing page, and scale the average cost up to the number of documents.